Portfolio AI Readiness, the ai-readiness skill in the private-equity plugin of Anthropic's financial-services GitHub repository, ranks AI opportunities across a fund's portfolio companies and includes the note "Failed pilots are signal." Under this note, a past attempt counts as information. If a company's management already tried something and it didn't stick, the skill tells Claude to find out why before proposing the same thing again.